**Working past a Standard or Premium seat's allowance in Claude Enterprise**

A team member with a Standard or Premium seat on a legacy seat-based Claude Enterprise plan has a usage allowance that comes with the seat's flat monthly fee, and that allowance can be used up. Reaching the seat's included limits does not have to end the person's work, because these plans offer a way to keep going beyond them. The feature that makes this possible is called usage credits.